**A teammate set the OCSF product name to "Claude" and keeps a hand-written list of `type_uid` numbers for our Security posture events. Is either right?**

The product name is wrong, and `type_uid` has a formula. Each event that you map from a Compliance API Security posture activity to the Open Cybersecurity Schema Framework (OCSF) carries three fixed values: `metadata.version` is `1.6.0`, `metadata.product.vendor_name` is `Anthropic`, and `metadata.product.name` is `Compliance API`. None of them is read from the activity. Compute `type_uid` as `class_uid * 100 + activity_id`. With class `3004` and activity `1`, that gives `300401`:

```json
{
  "class_uid": 3004,
  "activity_id": 1,
  "type_uid": 300401,
  "metadata": {
    "version": "1.6.0",
    "product": { "vendor_name": "Anthropic", "name": "Compliance API" }
  }
}
```